The head of a platform that runs many separate stock-picking teams wants to give analysts an AI assistant, and she wants what one team builds up to stay with that team. For fundamental long/short and multi-manager firms, Anthropic's guide "The AI Investment Firm" suggests starting with Claude on three jobs: coverage models in Excel, overnight earnings work, and the portfolio manager's morning brief. The guide also names the process distinctive to this kind of firm, which answers her concern directly. Skills and memory are kept separate for each pod, meaning each investment team, so that every team's context stays its own. She would therefore begin with the spreadsheets, earnings nights and morning briefs, and set up skills and memory pod by pod.